"Per-file obligations," section 6 of the Claude Code Migration Kit's `RULEBOOK.md` template, requires every translated file to end with a status trailer in this form:

```
// PORT STATUS: confidence=[high|medium|low] todos=[N]
```

The trailer reports a confidence level and a count of todos. Reviewers check it against the number of `TODO(port)` markers actually present in the file, and a trailer that undercounts is treated as a finding.